A user who mentions an "RFC", a "PRD", a "design doc" or a "decision doc" has named one of the document types that cue Claude to offer a guided co-authoring workflow. Requests worded as "write a doc", "draft a proposal", "create a spec" or "write up" have the same effect, and so does any sign that a substantial writing task is beginning. These are the trigger conditions of doc-coauthoring, the skill Anthropic publishes at `skills/doc-coauthoring/SKILL.md` in anthropics/skills on GitHub.